**Revising and returning to work made in Claude**

After Claude produces a deck, doc, design, sheet, board or dashboard, the person has two ways to revise it: edit it directly or ask Claude for the change. Other work products of this kind, called artifacts, can be changed by asking Claude. Teammates can see the work once it is shared with them. Which types are available in an Enterprise organization depends on what an organization Owner has switched on. To reopen earlier work, the place to look is the Artifacts tab in the sidebar.